An accounting tool for freelancers moved its Claude login from ES256 to RS256 signatures in the Claude Console. Its developer left the background renewal job verifying ES256, reasoning that people who logged in last week would keep the old format. Once the change took effect, renewals for those very users began failing verification.

In signing in with Claude, a Beta Service, a refresh (a token request that trades a `refresh_token` for new tokens) follows the app's signing algorithm setting. After a switch between ES256 and RS256 takes effect, the ID token from a refresh is signed with the new algorithm. The date of the person's original sign-in makes no difference.

The renewal job should apply the same rule as the login handler: accept the algorithm that the app is set to, here RS256, with both allowed only during the switch.